**How do summary indexed documents actually work with Claude?**

*I'm new to this. Someone suggested "summary indexed documents" for searching our pile of agreements. What would I build?*

You build two stages, and Claude does the work in both. First, go through your corpus, meaning the full set of agreements, and have Claude produce one concise summary per document. Second, take the query being asked and have Claude rank how relevant each of those summaries is to it. The items being ranked are the summaries, and that ranking orders the documents for retrieval. This is an advanced kind of retrieval-augmented generation (RAG) that uses less context than traditional RAG methods. For working code, see the summarization recipe in the Claude Cookbook: https://platform.claude.com/cookbook/capabilities-summarization-guide.